**The `state` attribute of `anthropic_compliance_settings`**

`state` is the single top-level attribute of `anthropic_compliance_settings`, a data source in the public beta Anthropic Terraform provider. It is read-only, its type is Attributes, and it tells whether the Compliance API is enabled for the organization. The schema documentation lists it under the "Read-Only" heading as follows:

```
- `state` (Attributes) Whether the Compliance API is enabled for this organization.
```

No required arguments and no optional arguments appear in the documented schema of this data source.